`Display` on `anthropic.ThinkingConfigAdaptiveParam`, the adaptive thinking config in the Anthropic Go SDK for the Claude API, governs whether thinking blocks contain text. Its default is omitted on Fable 5/5.1/5.2, Mythos 5/5.1/5.2, Opus 4.7+ and Sonnet 5+, and under that default the thinking text is empty. Seeing the text on those models is an opt-in, made with the summarized value:

```go
adaptive := anthropic.ThinkingConfigAdaptiveParam{Display: anthropic.ThinkingConfigAdaptiveDisplaySummarized}
```